The enablement lead at a marketing agency keeps a spreadsheet of the add-ons that colleagues have built for Claude and offered to the rest of the company. It depends on people remembering to message her, and it is always out of date.

The Compliance API activity feed replaces that spreadsheet. When a member submits one of their own skills or plugins for publication into the organization library, the feed records an `org_library_submission_created` activity:

```http
GET /v1/compliance/activities?activity_types[]=org_library_submission_created
```

Each record identifies the submission with `library_submission_id`. The field `source_kind` says whether the item was submitted as a "skill" or a "plugin", with "unspecified" as a third possible value. The member's own skill or plugin is named by `source_plugin_id`, a field used for both kinds, and `source_plugin_version_id` gives the exact version that was submitted.